To let a colleague link an organization to your not-yet-live Linked billing app on Claude Platform (beta), you need the email address of their Claude account. In the Claude Console, go to the OAuth apps page, open the app and select the **Settings** tab. Type the address under **Who can link** and click **Add**, do the same for anyone else, and finish with **Save changes**. The field you are filling is the **Test users** list.